There is a 30-second sleep in the handler of a trivia night host bot. Its author added it so that a user's record would have time to catch up after a notice that a ban had ended.

The sleep can go. With organization webhooks, in beta on the Claude API, Anthropic sends a user profile event only after the profile shows the change. A profile retrieved with `GET /v1/user_profiles/{id}` afterward shows that change or a later one. Following `user_profile.enforcement_action_resolved`, the resolved restriction or ban is no longer in the profile's `enforcement_actions` list, which holds only open actions.

"A later one" matters: the list could already contain a newer action, and events might arrive late or out of order, so the handler acts on what the profile says now. Anthropic doesn't send user profile events at present, because their delivery isn't live.